Two entries ending in "exemption" show up in a customer record, and a developer on a video-game localization tool can't tell which one relates to the model menu and which to the workspace a studio's requests go through.

Both are features of Enterprise Frontier Safeguards (EFS), which the tool's vendor offers to customers on Claude Platform. They appear under `programs.efs.features` when the studio's user profile is retrieved with `GET /v1/user_profiles/{id}`, and each has a `status` of `active` or `inactive`.

`data_retention_exemption` concerns models: it lets the customer's traffic use models that normally require data retention. `human_review_exemption` concerns the workspace: it lets the customer's traffic use a workspace with Anthropic Human Review turned off.

The model menu should read the first entry, and the workspace logic should read the second. Checking each one matters, because either can become `inactive` while `programs.efs.status` remains `active`.